Actual deal outcomes and human-verified data serve as the reference against which each test case is graded when the investment bank OffDeal measures its AI agent's accuracy. The test cases are complex M&A (mergers and acquisitions) questions with several parts, run on real production data that often amounts to between 10 million and more than 100 million tokens of deal context. This benchmark is OffDeal's internal eval for Archie, its general-purpose agent on the Claude Agent SDK.